**A planning form with one question too few**

"How will we run it?" is the only infrastructure line in the launch plan for a theater company's prop-inventory agent. The developer writes "on our server" and then realizes that this settles very little.

Deploying self-hosted workers for Claude Managed Agents (beta, header `managed-agents-2026-04-01`, on the Claude API and Claude Platform on AWS) takes two separate decisions:

1. **How work is claimed.** An always-on process polls the queue continuously, or a webhook-triggered handler wakes on `session.status_run_started` and starts polling.
2. **Where sessions run.** In process, the claiming worker runs tool calls in one shared working directory. With sandbox per session, a poller launches a fresh sandbox for each session.

The answers narrow the choice of worker. The Python, TypeScript, and Go SDK workers handle both claiming methods. The `ant` CLI worker supports always-on polling but not webhooks. Both kinds support sandbox per session.